**Say we get a litigation threat and I run the legal plugin's incident brief. What is Claude pulling together, and from where?**

With `/brief incident [topic]`, the `/brief` skill in Anthropic's legal plugin (anthropics/knowledge-work-plugins) tells Claude to accept your incident topic or description, rapidly scan all connected sources for context, and compile an actionable incident brief. Five sources are named:

- Email, for communications about the incident
- Chat, for real-time discussions and escalations
- Documents, for relevant policies, response plans and insurance coverage
- Calendar, for scheduled response meetings
- The CLM (contract lifecycle management system), for affected contracts, indemnification provisions and insurance requirements

The brief is not legal advice, so qualified legal professionals should review it before anyone relies on it.